**testing-strategy: infrastructure**

The testing-strategy skill in Anthropic's Engineering plugin has an infrastructure entry that reads "Smoke tests, chaos engineering, load tests". Smoke tests are quick checks that basic functions work. Chaos engineering means deliberately introducing failures to see how a system copes. Load tests examine behavior under heavy demand. Infrastructure is the last of the skill's four component types, coming after API endpoints, data pipelines and frontend.